**Q: About to upgrade our Claude Code self-hosted runners to 2.1.352. What breaks?**

Claude Code 2.1.352 marks two self-hosted runner changes as breaking.

The first is log text, so update your alerts. The phrases `may be severed` and `NOT reaching the child` are gone. Look for `WARNING` lines with `NOT delivered` or `never acked`.

The second concerns `EnterWorktree`. With workspace trust, it now refuses a submodule or a repository that the session didn't start with. There are two ways around the refusal: use `cd`, or add this option in your wrapper:

```
--add-dir <path>
```

Check both your alert patterns and your wrapper before rolling out the release.